A developer at a hotel chain has a prompt-screening service running on her laptop. Her habit with webhooks is to expose a local port through ngrok and paste the temporary address into the settings.

That shortcut fails with Inference hooks, the Claude Enterprise feature that asks an AI security server for an allow or deny verdict before Claude processes a request. Anthropic's network policy blocks reverse-tunnel hosts, including ngrok and similar services, so tunnels are unsupported even for a trial run. She should deploy the service on a domain she controls. The endpoint has to meet four conditions:

- The URL begins with `https://`.
- It uses port 443.
- The host is publicly routable.
- It can be reached without any redirect.